The claude-ai-mcp draft announcement from Anthropic on removing Claude.ai's path-aware discovery fallback asks for two actions from anyone whose Model Context Protocol (MCP) server's OAuth authentication stopped working after January 8, 2026. The first is to implement Protected Resource Metadata (PRM), updating the server to support the standard OAuth discovery flow defined in the 2025-11-25 MCP Authorization specification. The second is to review the authorization server metadata and ensure that OAuth endpoints are correctly defined and discoverable via PRM.